An office manager at an architecture firm books site visits for colleagues. Before she suggests a travel add-on for Claude to the team, she wants to see exactly which functions it brings with it, so that she can describe it in a short note.

For the Rome2Rio plugin, the Claude marketplace page answers this under the heading "Tools", which lists the named functions that the plugin provides. There are two:

```
get-routes
get-schedules
```

The names line up with what the listing describes. It says Rome2Rio gives door-to-door route options with travel times, connections and estimated prices, and that it also shows schedules and ticket details when they are available. Her note can therefore say that Rome2Rio offers two tools, get-routes and get-schedules, and that schedule information depends on availability.